Nadia, a freelance web developer, has finished three helper definitions for her Claude Code plugin: one analyzes, one reviews and one generates. She isn't sure where the files go or how the plugin finds them.

According to the plugin-dev toolkit's agent-development skill, a plugin's agents live in its `agents/` directory, and all `.md` files in that directory are auto-discovered. An agent here is an autonomous subprocess defined in a Markdown file with YAML frontmatter. The skill shows this layout:

```
plugin-name/
└── agents/
    ├── analyzer.md
    ├── reviewer.md
    └── generator.md
```

Nadia creates `agents/` inside her plugin folder and saves each definition there with the `.md` extension, one file for each agent. Because discovery covers every `.md` file in the directory, a fourth agent added later goes in the same place, following the skill's `agents/agent-name.md` pattern.